**Guarding a database write fed by a stream**

An importer collects streamed JSON from the Claude API and is about to save the fields as a record. A refusal or the token limit could have ended that response early, so the importer has one check to make beforehand: the stop reason. For streamed structured outputs, the feature that holds responses to a schema, that value is delivered in the `message_delta` event.